`clear_at: "next_user_message"` on a `role: "system"` entry tells the Claude API to clear that entry once a later user message exists. When an application repeats such a turn-scoped system message every turn, the model therefore reads only the newest copy. Clearing is not deletion: older copies remain in the `messages` array. The model does not see them, and they add no input tokens. The feature is in beta and requires the header `mid-conversation-system-clear-at-2026-08-21`.